`execute(ctx, name, input)` is the hook method of `BetaAbstractComputerToolset20260801`, the base class of the Anthropic TypeScript SDK's beta computer toolset. Override it and call `super.execute(...)` to wrap your own code around each tool call. Leave out the `super` call to forward all calls to a remote desktop instead. The hook runs after the `confirm` approval callback, so an input modified inside it is checked by nothing. An override also marks all tools as served, so disable the unserved ones in `configs`.

```ts
// inside your execute(ctx, name, input) override
return super.execute(ctx, name, input);
```